**On turn five of a chat, should `previous_message_id` still point at the very first response?**

It should point at turn four's response. Cache diagnostics on the Claude API, which explains prompt cache misses by comparing consecutive requests, works as a chain. The opening request sends `"diagnostics": {"previous_message_id": null}`, which opts in when there is nothing to compare against yet. Every request after that sets `previous_message_id` to the `id` of the response immediately before it.

So turn two names turn one's `id`, turn three names turn two's, and so on. In a loop, keep one variable that starts as `null` (`None` in Python), send it as `previous_message_id`, and overwrite it with the new response's `id` after each call.